**When a custom output style drops Claude Code's engineering instructions**

Activating a custom Claude Code output style (a saved instruction set for role, tone, and format) removes the software engineering instructions of the `claude_code` preset by default, leaving the style's own text in their place. To retain them beneath your instructions, add `keep-coding-instructions: true` to the style's frontmatter. If that line seems to change nothing, the session may be on the shorter system prompt, which has no such instructions to keep. The full system prompt, the only one containing them, is chosen on any model when `CLAUDE_CODE_SIMPLE_SYSTEM_PROMPT` is `0`.